**`CLAUDE_CODE_DISABLE_TERMINAL_TITLE` in Claude Code**

`CLAUDE_CODE_DISABLE_TERMINAL_TITLE`, when set to `1`, has three effects in Claude Code. It disables the automatic updates to the terminal title that are based on conversation context. It skips the background request to the small/fast model that generates a session title. It also turns off the status reports that Claude Code sends to your terminal.

```bash
export CLAUDE_CODE_DISABLE_TERMINAL_TITLE=1
claude
```